# Decision guide: remote sessions and scheduled work in Claude Desktop

Several changes in Claude Desktop v2.110.0 (2026-09-15) concerned work that runs remotely or unattended. These questions sort out which of them need a decision.

**Can an SSH or WSL Code session be left idle?** Yes. The release changed these sessions to keep running when left idle in the background instead of being stopped. It also fixed a stall of up to 10 minutes after each reply, which occurred while the desktop app was closed or the computer was asleep.

**Which SSH engine should a third-party (3P) deployment use on macOS and Linux?**

* Keep the default if your organization's own SSH setup should apply, for example Kerberos sign-in and `ssh_config` options. Version 2.110.0 changed SSH connections in Code sessions on those two platforms to run through the device's OpenSSH `ssh` program by default.
* Set `sshTransport` to `builtin` if you want to keep the app's built-in SSH library. This setting was labeled beta.

**Should scheduled tasks be available in a 3P deployment?** If the answer is no, set `scheduledTasksEnabled`, which the release added, to `false`. The switch covers both Cowork and Code and has three effects: the Scheduled page disappears, tasks that already exist stop running, and Claude cannot schedule new work. Avoid it when existing tasks must continue.

**Should routines be viewed as a calendar or as cards?** That choice ended with v2.110.0. The release removed the calendar view from the Routines page in Code, so routines always show as cards.